**Glossary for building ticket routing on Claude**

**Ticket routing.** A classification task in which Claude analyzes the content of a customer support ticket and assigns it to a predefined category. Teams may define the categories by issue type, by urgency, by the expertise required, or by other relevant factors.

**Classification prompt.** The text sent to Claude for each ticket. Anthropic's example has five key components: the ticket placed inside `<request>` tags, a defined role as a classification system, instructions on output format, the list of valid intents, and few-shot examples.

**Intent.** The category label that Claude returns, wrapped in `<intent>` tags. `Support, Feedback, Complaint` is one of the labels in Anthropic's example.

**Summary.** A single sentence describing what the customer is asking, wrapped in `<summary>` tags.

**Few-shot prompting.** Including a few solved cases in the prompt. In Anthropic's example, every case shows a sample `<request>` and then the output expected for it. For a customer who wants to post a good review of an installer, the expected output is `<summary>The user seeks information in order to leave positive feedback.</summary>` with `<intent>Support, Feedback, Complaint</intent>` after it. The cases illustrate how the output should be formatted, which improves accuracy and consistency.

**Metaprompt recipe.** A notebook in the Claude Cookbook that has Claude write the first draft of a prompt, such as a ticket classification prompt. Its path is `misc/metaprompt.ipynb` in the `anthropics/claude-cookbooks` repository, and it can be opened in Colab at https://colab.research.google.com/github/anthropics/claude-cookbooks/blob/main/misc/metaprompt.ipynb.